using-wingspan-tools is the component of the Wingspan plugin for Claude that holds the shared rules every Wingspan tool call follows. Those rules cover ids, paging, previewing a write, and what the tools cannot do. According to its description, it should be loaded before any Wingspan tool call.